**The prefix check and compaction summaries**

The prefix check applies to thinking blocks on Claude models with preserved thinking, and it matters for threshold compaction, the Claude API beta feature (`compact-2026-01-12`) that summarizes older context. Thinking blocks in recent assistant turns were produced while the full history was present. If an application keeps those turns but replaces the history before them with a `compaction` summary, the blocks fail the check. A failed check can cause a 400 error, which is the reason to strip `thinking` and `redacted_thinking` blocks from kept turns.